# Design Note: Why Subagents Save Context in Claude Code

## The constraint

Claude Code gives Claude a working memory called context, and the window that holds it has a fixed amount of space. Anything spent on one purpose is unavailable for another, which is why it matters to optimize how the window is used.

## The problem case

Some questions have a short answer and a long path to it. Consider:

```
where are the authentication endpoints located?
```

You care about the location and nothing else. If the main agent does the searching itself, the files it reads on the way count against the same window that holds your feature work.

## The mechanism

A *subagent* is an agent that works alongside the main one. Two properties define it:

- It runs in parallel with the main agent.
- Its context window is completely separate from the main agent's window.

Given the authentication question, the subagent performs the search in its own window and returns only a summary to the main agent. The primary context receives the answer and stays clean of the intermediate work.

## When the pattern fits

Delegation suits tasks where the answer is all you need. The test is whether a summary is enough for you to continue. Locating endpoints passes that test, because once the main agent knows where they are, it can carry on with the feature you are building.